A hospital cafeteria's menu planner rewrites an earlier user message whenever the chef changes the weekly budget. After one such rewrite, the following request comes back with a 400 error, although the app has never asked Claude to think.

Preserved thinking can explain this. When the Claude API's SDK tool runner (beta) runs on a model with preserved thinking, changing an earlier message, the system prompt, or the tools invalidates the thinking blocks that come after the change. The next request can then get a 400 error, whether or not thinking was requested.

The planner should avoid touching what the runner already sent. Depending on the SDK, it can append the new budget as a fresh message. To shorten the history, it can compact the conversation.